A theater's lighting assistant queues a cue change through a tool that Claude calls. The loop waits for the tool block's closing event before doing anything, and during one rehearsal it waits for an event that never comes.

Streams from the Claude Messages API don't promise a `content_block_stop` for every `tool_use` block. The block can stay open, and when it does, no further block follows it. With a strict tool call, the input might also arrive all at once at the end of the call, so steady progress isn't a dependable sign either.

The signal to act on is the stop reason, which arrives in a `message_delta` event. The assistant should keep reading events, check `stop_reason`, and execute tool calls only when its value is `tool_use`. With any other stop reason, the lights stay as they are.